When a patch lands in a repository watched by Claude Security (beta, Claude Enterprise), Claude compares the changed code with the open findings and sets the matching finding to fixed. Should the same issue turn up in a later scan, that finding returns to the open state automatically. To begin such a patch, a user clicks "Fix" on the finding, which brings up Claude Code to work on that one vulnerability.